# Which Get Cost By Dimension request fits your platform?

Get Cost By Dimension, the beta endpoint that returns organization cost in USD by dimension, can be called on three platforms. The path always ends in `/v1/organizations/analytics/cost`, and all three forms send `anthropic-version: 2026-10-21` together with `anthropic-beta: analytics-usage-cost-2026-08-24`. The host and the credentials are what differ. Organizations with HIPAA readiness enabled get a 400 error, because the endpoint is not available to them.

**If you use the Claude API directly,** call `api.anthropic.com` with an API key as the bearer token. The key needs the `read:analytics` scope, or it can be an Admin API key.

```bash
curl -G https://api.anthropic.com/v1/organizations/analytics/cost \
    -H 'anthropic-version: 2026-10-21' \
    -H 'anthropic-beta: analytics-usage-cost-2026-08-24' \
    -H "Authorization: Bearer $ANTHROPIC_API_KEY" \
    -d 'starting_at=2026-09-01T00:00:00Z'
```

**If you use Claude Platform on AWS,** the host contains your region and the request is signed with SigV4 from AWS credentials. A session token header and a workspace ID header go along with it.

```bash
curl -G https://aws-external-anthropic.$AWS_REGION.api.aws/v1/organizations/analytics/cost \
    -H 'anthropic-version: 2026-10-21' \
    -H 'anthropic-beta: analytics-usage-cost-2026-08-24' \
    --aws-sigv4 "aws:amz:$AWS_REGION:aws-external-anthropic" \
    --user "$AWS_ACCESS_KEY_ID:$AWS_SECRET_ACCESS_KEY" \
    -H "x-amz-security-token: $AWS_SESSION_TOKEN" \
    -H "anthropic-workspace-id: $ANTHROPIC_AWS_WORKSPACE_ID" \
    -d 'starting_at=2026-09-01T00:00:00Z'
```

**If you use Google Cloud (Anthropic managed),** the URL names your project, and the bearer token is an application-default access token printed by gcloud.

```bash
curl -G https://claude.googleapis.com/v1/projects/$ANTHROPIC_GOOGLE_CLOUD_PROJECT/locations/global/claudeOrganization/invoke/v1/organizations/analytics/cost \
    -H 'anthropic-version: 2026-10-21' \
    -H 'anthropic-beta: analytics-usage-cost-2026-08-24' \
    -H "Authorization: Bearer $(gcloud auth application-default print-access-token)" \
    -d 'starting_at=2026-09-01T00:00:00Z'
```

To summarize by credential: an Anthropic key points to the first form, an AWS access key pair with a session token to the second, and a gcloud token to the third. Of the three requests shown, only the AWS one includes `anthropic-workspace-id`.